**Tracing a logged command back to its request**

A week after an agent ran, you may want to know whose request led to a particular shell command. That lookup works only if the record was kept and holds identifying details, such as the end user and the `tool_use_id` of Claude's call to the bash tool (`bash_20250124`, Claude API). Retention takes an explicit step in Python: send the records to a file or a logging pipeline. Left at its default, the setup below writes them to `stderr`, and the function responsible is `logging.basicConfig`.

```python
logging.basicConfig(level=logging.INFO, format="%(asctime)s %(message)s")
```